Round-the-clock reachability is what Anthropic requires of one contact named in the application for Enterprise Frontier Safeguards, currently in beta. Before applying, ask your security team who can be reached 24/7. Claude Platform applicants should also confirm that the address shares their own email domain, since an address on another domain doesn't meet the rule there. The application calls this the security contact.